**Q: I want to stand up Anthropic's long-horizon coding agent demo in my own AWS account. What should I sort out before touching the infrastructure deploy?**

The checklist for new forks in LEARNINGS.md of the archived repository anthropics/riv2025-long-horizon-coding-agent-demo, meant for deploying to a new AWS account or GitHub repository, lists four preparatory steps:

1. Run `unset AWS_REGION`, or verify that the variable is set to your target region.
2. Delete `infrastructure/package-lock.json` and regenerate it with `npm install`.
3. Run `cdk bootstrap aws://<ACCOUNT_ID>/<REGION>`, substituting your 12-digit AWS account number and target region.
4. Set `AGENT_RUNTIME_ID`, `EXECUTION_ROLE_ARN`, `VPC_ID` and `GITHUB_REPO` in the Makefile or in a `Makefile.local` file.